**Q: Claude for Word redlining: Enterprise only?**

No. Anthropic's changelog entry of December 16, 2026 says that the new editing and redlining experience is available in the Claude for Word add-in on four plans: Pro, Max, Team, and Enterprise. That experience lets a user ask Claude to work through a counterparty's markup. In tracked changes mode, every edit from Claude returns as a tracked change, and the changes appear together in one place for the user to review and then accept or reject individually. A user on Pro, Max, or Team therefore has access through the add-in, as does a user on Enterprise.